**Our router picks between `claude-haiku-4-5-20251001` and `claude-opus-4-8` per request. Both support thinking, so one shared setting is safe, right?**

Don't assume so. Thinking is supported on both models, but support doesn't mean identical handling. The Claude API's `thinking` field configures the feature, and each model has its own behavior for each value of that field.

Look up what each model in your router does with the value you intend to send, and store the setting per model rather than as one shared constant. Repeat the check whenever a model joins the pool. The billing rule is common to them: thinking tokens are billed as output tokens, with no separate price for thinking, and token prices are set per model.